**Q: I've just connected Zoho Books to Anthropic's Small Business plugin and I'm new to all this. What can Claude actually read from my books when it closes the month?**

The month-end-prep skill's Zoho Books reference lists what the connector holds. On the sales side there are invoices, estimates, sales orders and customer payments. On the spending side there are expenses and purchase orders. It also has your bank and cash accounts, each with balances and a count of uncategorised transactions, and your contacts, both customers and vendors, with a 1099 flag. The chart of accounts comes with balances when `list_chart_of_accounts` is called with `showbalance`. Finally, the organisation record gives the country, the currency and the fiscal year start.